`engine.py` and `pipeline.py` in Anthropic's cookbook "Content policy enforcement with Claude" hold the rule engine and the two Claude stages, the compiler and the extractor. The notebook `guide.ipynb` imports them and covers the schema, rule language, engine, compiler, LLM assertions, extraction, adding rules from plain English, domain swap and evaluation. `evaluation/run_eval.py` runs the whole pipeline against the labeled samples in all three domains (ad creatives, product listings, and comments and reviews). It is run from `capabilities/content_moderation/`:

```bash
python evaluation/run_eval.py
```